The advisor tool, a beta feature, has a restricted choice of advisor model on Claude Opus 5.6 (`claude-opus-5-6`). The API rejects Sonnet models, Haiku models and any Opus model before Claude Opus 5 in that role, so the Messages API request has to name a supported advisor. Each supported advisor returns its advice encrypted. If code from Claude Opus 4.8, 4.7, 4.6 or Claude Sonnet 5 reads the advice text, that code must be updated.